A ticketing startup's developer wants Claude to look up seat maps through a partner's service, which requires an API key. The quick workaround is to write the key into the instruction file, with a comment promising to rotate it later.

That instruction file is part of an Agent Skill, and API keys, tokens and passwords should never appear in Skill content. This holds for `SKILL.md`, other files in the directory and bundled scripts alike. Secrets placed there are exposed in Git history and in the context window, which is why hardcoded credentials carry a High concern level in the enterprise risk tier assessment.

The partner key belongs in an environment variable or a secure credential store. On the reviewing side, verifying that no credentials are hardcoded is its own step in the enterprise review checklist, completed before deployment for third-party and internal Skills.